**Q: When the Champion Kit's reader agent sends findings back, what stops a bad value from being acted on?**

The agent you mean is `repo-scout`, the read-only helper in the Champion Kit plugin for Claude Code. Commands such as `/champion-kit:maturity` and `/champion-kit:patterns` hand their reading to it, and it returns a report of counts, citations and words from fixed lists.

The command that receives the report applies three safeguards. If any value isn't in a safe form, it drops the whole report, not only that value. It never runs the reported values as commands. It also shows you each finding to confirm before that finding is used.